Operations Command Center and Quality Register are the two dashboards kept by Anthropic's Claude for Manufacturing plugin. When `daily-production-report` runs as the morning pulse, it publishes one Operations Command Center per site to the user's Claude artifact store on the first run and updates that page afterward with today's numbers and 14- and 30-day trends from stored days. The NCR (nonconformance report) and 8D skills maintain the Quality Register the same way, listing every open corrective action with customer notification clocks first. Both stay private until shared, and a run says "updated" only when the publish actually returned.